**How do I start launch-your-agent? Any install step?**

There is nothing to install for the skill itself. Clone Anthropic's repository, move into the folder and start Claude Code there:

```bash
git clone https://github.com/anthropics/launch-your-agent.git
cd launch-your-agent
claude
```

Once Claude Code is running, type:

```
/launch-your-agent
```

Claude Code automatically picks up the skills stored in `.claude/skills/` when you run it inside the cloned folder, which is why the `cd` comes before `claude`. You do need Claude Code already installed and signed in. The command starts the skill that helps you build an agent on Claude Managed Agents.